**Declaring a plugin's MCP server without a separate config file in Claude Code**

A Claude Code plugin that includes a `server.js` MCP server doesn't need an extra JSON file or a bundle to register it. The author can choose a name for the server, here `deploy-api`, and write its config beside that name in `.claude-plugin/plugin.json`:

```json
"mcpServers": { "deploy-api": { "command": "node", "args": ["${CLAUDE_PLUGIN_ROOT}/server.js"] } }
```

Claude Code uses the object as a set of server configs keyed by name. Among the shapes that the manifest's `mcpServers` key accepts, this one is the inline map.